A config validator at an insurance-quoting company accepts only eight-digit dates in the field that locks Claude's add-on packages to a release. It passed Anthropic's package and rejected the company's own.

The validator is too narrow, because the `version` format of an Agent Skill depends on its source. Agent Skills are folders of instructions, scripts, and resources, listed in the `container` parameter of a Messages API request. Anthropic Skills (`type` of `anthropic`) take a date-based version such as `20251013`. Custom Skills (`type` of `custom`) take a version ID such as `skver_01AbCdEfGhIjKlMnOpQrStUv`. Either source also accepts `latest`.

A pinned custom entry in Python:

```python
{
    "type": "custom",
    "skill_id": "skill_01AbCdEfGhIjKlMnOpQrStUv",
    "version": "skver_01AbCdEfGhIjKlMnOpQrStUv",
}
```

The rule should branch on `type`, allow `latest` in both branches, and permit a missing value, since `version` is optional.